**I found a way around Claude's refusals on a topic that has nothing to do with biology. Do I send it to the HackerOne model safety bounty?**

Send it to Anthropic's Model Safety Disclosure Program instead. The Model Safety Bug Bounty Program on HackerOne has a narrow scope: it covers only biological jailbreaks of Anthropic's Constitutional Classifiers. A jailbreak on any other topic falls outside it. The same routing applies to other model safety issues that the bounty's scope doesn't include, and those also go to the Model Safety Disclosure Program. A third category has its own channel: technical vulnerabilities in Anthropic's information systems, such as SQL injection or XSS, are reported under the Responsible Disclosure Policy.